**Decision guide: what a Claude for Manufacturing quote says about its date**

The quote-build skill in the Claude for Manufacturing plugin checks a requested delivery date against the plant's planning or schedule export. Its reference file `date-and-load.md` tells Claude what to report in each situation.

*The date can be met.* Claude says so and states what the date depends on. Usually the dependencies are material arriving and the current load holding.

*The date cannot be met.* Claude says that plainly and supplies the earliest date that can be met. Silently promising an impossible date is the failure this step exists to prevent, whereas a realistic alternative gives the estimator a commercial conversation they can actually have.

*No planning or schedule export is available.* The quote carries a stated lead time with an explicit caveat that it has not been checked against current shop load and should be confirmed with scheduling before release. Leaving the caveat off is never acceptable, since a quote without one reads as a date that was checked.

*The export exists but is stale.* Claude gives the load as of the export's last refresh and does not describe it as current. A load picture from three weeks ago has missed everything booked since then. Citing the plugin's shared file `absent-is-not-zero.md`, the skill calls a stale figure presented as current the worst available outcome.

Whatever the result, Claude names what the check covered and what it did not. A check that examined machine hours but had no view of labour availability should say so. The skill describes this as "the difference between a caveat the estimator can weigh and a promise they cannot."